**Q: Which tools in the MongoDB Atlas plugin for Claude deal with clusters? Exact names, please.**

Six tools in the plugin's Claude marketplace listing have "cluster" in their names:

- `atlas-create-cluster`
- `atlas-create-free-cluster`
- `atlas-inspect-cluster`
- `atlas-list-clusters`
- `atlas-pause-resume-cluster`
- `atlas-upgrade-cluster`

Creation appears twice, since `atlas-create-free-cluster` is listed separately from `atlas-create-cluster`. Pausing and resuming share one tool name. The listing's description of infrastructure management says that the MongoDB Atlas plugin can create and upgrade clusters and inspect cluster metadata across your projects and organizations.